**Forum thread: "My app drags whenever it calls the Claude API, and I can't tell why"**

*Question.* Our order-support tool makes several Claude API calls per ticket, and the whole thing feels sluggish. I could cut the prompts, switch models or turn on streaming, but I'd be guessing. Is there something that shows where the time goes?

*Answer.* Start by locating the wait. The Claude API skill provides a command for this, which you run in Claude Code:

```
/claude-api latency-optimize
```

The `latency-optimize` subcommand measures where your application waits for the Claude API. It also tests changes that shorten that wait without lowering output quality, so it covers both the diagnosis and the trial of fixes.

*Follow-up.* Faster would be welcome, but I'm worried the answers will get worse.

*Answer.* The command addresses that, since the changes it tests are ones that cut the wait while output quality holds. The Claude Cookbook notebook on latency optimization makes the same pairing in its own way: it checks that output quality stays above a threshold while latency techniques are applied to a sample agent.

One caution on timing applies before you use either of them. It's better to first engineer a prompt that works well without model or prompt constraints, and to try latency reduction afterward. Optimizing for speed too early might keep you from discovering what top performance looks like for your task. If your ticket prompts already produce answers you're happy with, run the command in Claude Code and see where the waiting happens.